Seven idle days is how long a session's `/workspace` usually remains once self-hosted Claude Managed Agents on Docker Compose has been upgraded from 0.16.0 or earlier. Make sure the disk has room for every session's workspace over that time. If you would rather free the space sooner, add a shorter duration to `.env` with the variable `CMA_SANDBOX_WORKSPACE_KEEP`, for example:

```
CMA_SANDBOX_WORKSPACE_KEEP=3d
```